A postdoc adds up his week and finds that most of it went to hunting for papers, cleaning files and tweaking other people's procedures, while promising datasets sat unopened. He wonders whether anyone has built a tool in response to exactly this.

The Stanford researchers behind Biomni started from the same observation. According to Anthropic's case study, they saw colleagues spending 80% of their time on repetitive tasks: searching literature, preprocessing data and adapting protocols. Critical insights stayed buried in unexplored datasets because humans could not process the volume. The team concluded that incremental improvements would not be enough and that the field needed an AI agent able to handle the full spectrum of research tasks autonomously. Biomni, built on Claude, is the agent they made.